The PayPal MCP server, which enables AI agents to interact with the PayPal platform over MCP (Model Context Protocol), has three product tools in its Claude marketplace listing. They are `create_product`, `list_product` and `show_product_details`. The second name is written with the singular "product," unlike the plural forms in the same server's `list_disputes` and `list_invoices`.